**Applying an Amazon Bedrock guardrail to all gateway traffic to Bedrock**

To have one of your Amazon Bedrock guardrails cover each request that the Claude apps gateway routes through its Bedrock upstreams, configure the guardrail on the upstreams themselves. Setting it on only some of them is not an option, because either every Bedrock upstream carries it or none does. Claude Code 2.1.281 added this capability on September 23, 2026, under the key `guardrail`, written in the form `guardrail: {id, version}`.